Reselling Claude API access means that some requests come from a buyer rather than from your own product, and Python code can attribute them to that buyer in two calls. The first registers the buyer as a user profile, a record of one end customer; because this customer purchases API access, `access_type` is `"passthrough"` rather than the default `application`. The second sends a message carrying `profile.id`. Those calls are `client.user_profiles.create` and `client.messages.create`:

```python
profile = client.user_profiles.create(
    name="Example Corp",
    access_type="passthrough",
    external_user_details={"reference_id": "cust-123"},
)
message = client.messages.create(
    model="claude-opus-5-6",
    max_tokens=16000,
    messages=[{"role": "user", "content": "Hello"}],
    user_profile_id=profile.id,
)
```